A `null` value is how the Anthropic PHP SDK signals that a Claude Files API file never had an expiry set, as long as the request goes through `$client->files` without a beta header (SDK 0.43.0 or later). Code that still carries `files-api-2025-04-14` sees something else: the field is returned only for files that do expire. Either way, the property in question is `expiresAt`, and dropping the header gives the consistent `null` for files with no expiry.

```php
if ($file->expiresAt === null) {
    echo "No expiry\n";
}
```